**Q: The MCP server comes only from a plugin, and we don't push it ourselves. Can I still set tool approvals for it?**

Yes. In Claude Desktop on 3P (third-party), add an entry to `managedMcpServers` with `transport: "policy-only"`, which is the form meant for a plugin-only server. An entry's policy covers a plugin's server that has the entry's name or URL, so give the entry the plugin server's name and add a `toolPolicy` that maps tool names to `allow`, `ask` or `blocked`.

```json
"managedMcpServers": [
  {
    "name": "plugin-server-name",
    "transport": "policy-only",
    "toolPolicy": {
      "read_*": "allow",
      "delete_*": "blocked"
    }
  }
]
```

The `name` must be unique among your entries, and changing it later can break the match with the plugin's server.